**Review comments on a draft briefing about the Microsoft 365 connector**

An admin drafted four statements about what Claude can do with work accounts through the Microsoft 365 connector. Each one needed a correction.

> "`read_resource` needs Files.Read.All."

That holds only for files. The tool reads items by URI, and the permission follows the item:

| Item | Permission |
|---|---|
| Files | Files.Read.All |
| SharePoint pages | Sites.Read.All |
| Email | Mail.Read; Mail.Read.Shared for shared mailboxes |
| Calendar events | Calendars.Read; Calendars.Read.Shared for shared calendars |
| Teams chats | Chat.Read |
| Teams channels | ChannelMessage.Read.All |
| Meeting transcripts | OnlineMeetings.Read and OnlineMeetingTranscript.Read.All |

> "With write tools on, Claude can forward a supplier's email with its attached invoice."

It can't. `outlook_forward_mail` forwards an existing message under Mail.Send, the permission it shares with `outlook_send_mail` and `outlook_send_draft`, but attachments aren't supported in any write tool. Sending, forwarding and drafting all reject messages with attachments, so preparing a draft first doesn't get around the restriction.

> "`sharepoint_delete_item` erases files for good."

The tool moves the file or folder, including its contents, to the recycle bin. It doesn't delete permanently.

> "Everything Claude writes is tagged as coming from an agent."

The tagging is narrower than that. Emails Claude sends include an attribution header identifying them as agent-initiated, while file writes, calendar writes and Teams messages aren't currently tagged. The briefing should also list the rate limits, which apply per user to writes, sends and recipients.